**Unfinished keywords at the end of partial JSON in the Anthropic TypeScript SDK**

JSON text that stops early can stop partway through a literal, leaving a fragment like `nul` where `null` was being written. The Anthropic SDK for TypeScript's vendored partial JSON parser drops that fragment, provided that the end of the text is what cut it off. Every other unknown word gets different treatment and is rejected. As a local change to `parser.ts` in `src/_vendor/partial-json-parser`, the recognition of these unfinished literals is done with `LITERALS` and `isTruncatedLiteral`.